The final `narrative.md` from `/claude-api hillclimb`, the workflow that improves a Claude-powered app against a fixed eval, has a set layout. The final status table stays at the top. Below it comes an executive summary in four parts, in this order: **Recommended change**, **Versus baseline**, **Why trust this**, and **What else was tried**. The file is rewritten into this form when the loop ends, and `report.html` is regenerated after that.